Replacing the Claude Haiku 4.5 tool `computer_20250124` normally means adopting the `computer_toolset_20260801` toolset, since Claude Haiku 5.5 rejects the old tool with a 400 error. An application that calls Claude Haiku 5.5 on Amazon Bedrock has a second accepted route, one that uses a tool and a beta header. The header is `computer-use-2025-11-24`, and the computer use tool that it accompanies is `computer_20251124`.